**I assumed the scopes for Zoom Docs MCP would also cover Whiteboard in the Zoom plugin. Is that so?**

No. The Zoom plugin's zoom-mcp runbook says Whiteboard uses a separate scope set, and it sends you to `whiteboard/SKILL.md` for the details.

For Zoom Docs MCP itself, the runbook names two minimum OAuth scopes. `docs:write:import` lets you create a new file by import, and `docs:read:export` lets you read file content in Markdown format. Put those two on the token for Docs work, and consult the Whiteboard skill file for what a Whiteboard token needs.